**How far back does Claude Code analytics data go?**

*I assumed old records in the Claude Code Analytics API expire after some window, so I was planning around a deletion deadline. When is it?*

There is no specified deletion period for this data. Historical Claude Code analytics data is retained and stays accessible through the Claude Code Analytics API, so there's no stated deadline to plan around.

To retrieve history, keep in mind that each request returns metrics for one day. Set `starting_at` to a UTC date in YYYY-MM-DD format, and repeat the request for every day in the range you want. Within each day, pass the response's `next_page` value as `page` until `has_more` is `false`.